Claude for Word, the Microsoft Word add-in for Pro, Max, Team, and Enterprise plans, supports two review tasks. It can work through a document's comment threads, editing the anchored text (the passage that a comment is attached to) and replying with what it changed. It can also summarize counterparty redlines, meaning revisions marked by the other side, and flag the revisions that are worth pushing back on.